Some Claude for government users carry on working even when their organization's billing account holds no credits, since their seat tier (the bundle of model access and spending allowance) isn't funded from credits. On the same tier, an owner sees no spend limits and has no way to delete it or alter what it permits. These traits mark an Anthropic-managed tier. Anthropic provides such tiers to agencies that buy seats, which then have no tiers to build themselves.